**Computer use and tool use in Claude**

Computer use in Claude is built on the same foundation as regular tool use and works in exactly the same way. In tool use, a developer describes a function to Claude, Claude asks for it to be called, and the developer's server runs it and returns the result. What changes with computer use is the job the tool does. Where an ordinary tool might call a weather API or a database function, the computer tool lets Claude make requests to control a computer interface.